**Types on one side, match fields on the other**

When scripting Claude's tool access in Slack, a developer meets two sets of endpoints with different vocabularies. One set deals in types and has limits; it handles the service credentials in a Bundle, which is a named set of access to tools. The other uses match fields, has limits too, and handles allowed or blocked domains. They are the credential endpoints and the domain endpoints of the Claude Tag API (beta, Claude Enterprise organizations only).